Before storing anything, the backend developer for a newsroom's fact-checking tool needs to know which columns a record of each agent run could have. On Claude Managed Agents a run is a session, meaning a running agent instance inside an environment. The key fields of the session object are:

- Identity: `type` (always `"session"`), `id` and a human-readable `title`.
- State: `status`, one of `idle`, `running`, `rescheduling` or `terminated`.
- Times: `created_at`, `updated_at` and `archived_at`, all ISO 8601 timestamps, the last one nullable.
- Setup: `environment_id`, `agent` (the agent configuration) and `resources` (an array of attached files, repos and memory stores).
- Labels: `metadata`, holding user-provided key-value pairs.
- Accounting: `usage` (cumulative), `stats` (timing statistics) and `budget`.

`budget` is the spend cap when one was set at creation, so her schema should allow for sessions without it. No workspace field is returned.